**`connector_previously_removed` (HTTP 400)**

`connector_previously_removed` is an error code of the Admin API's Approve Connector Request endpoint (`POST /v1/organizations/connector_requests/{directory_connector_id}/approve`), sent with HTTP status 400. It means that the organization enabled this directory connector earlier and has since removed it. Only an owner in claude.ai can enable the connector again, and that action approves the Connector Request, the object that gathers the members' requests for the connector. The endpoint is part of the beta Connectors API for Claude Enterprise organizations, which Claude Console organizations and organizations with HIPAA readiness enabled cannot use.